Logging every message while Claude works in a browser takes a short TypeScript program on the Claude API. Construct a provider's driver, which controls the browser, wrap the run in `try`, and release the driver in `finally` because nothing in the runner closes it. The Anthropic SDK method that starts the agentic loop for the beta browser toolset is `client.beta.messages.toolRunner`. `ExampleBrowser` is a made-up placeholder for a real provider's class.

```typescript
import Anthropic from "@anthropic-ai/sdk";
import { ExampleBrowser } from "example-browser-provider"; // placeholder

const client = new Anthropic();
const browser = new ExampleBrowser();
const task = "Go to example.com and summarize the page.";

try {
  const runner = client.beta.messages.toolRunner({
    model: "claude-opus-5-6",
    max_tokens: 1024,
    tools: [browser],
    messages: [{ role: "user", content: task }]
  });
  for await (const message of runner) {
    console.log(message);
  }
} finally {
  await browser.close();
}
```